# True or false: five claims about the Access Transparency log

Each claim concerns the beta transparency log, the append-only, signed record of Access Transparency events that Anthropic serves through the Compliance API. A checkpoint is a signed statement that commits to every entry so far, and a leaf is one event's entry in the log.

**1. The log serves nothing but hashes.** False. Entry bundles at `GET /v1/compliance/transparency_log/tile/entries/{index}` contain event plaintext, namely each event's canonical bytes. For that reason the Activity Feed's scope is required on every transparency log endpoint.

**2. Any Activity Feed row can carry `transparency_log_leaf_index`.** False. On `GET /v1/compliance/activities`, only `anthropic_access` and `cmek_preserve` events have this integer, and they have it whenever a leaf exists. The value is assigned at append time and is not one of the leaf's own fields.

**3. An empty consistency proof can be a correct answer.** True. A consistency proof shows that the latest checkpoint extends an earlier one. When the `from` parameter equals the latest tree size, the endpoint returns the empty proof. A held checkpoint of size 0 needs no proof at all, since every log extends the empty log: adopt the latest checkpoint directly.

**4. When the log cannot prove that it extends a checkpoint it signed for you, the request was probably wrong.** False. Record that outcome as a verification failure, not as a usage error.

**5. A fault in obtaining the index makes the feed serve the event without one.** False. While you are enrolled and your log exists, events are appended to the log before the feed serves them. A fault holds the event back. It is already in the log, and it shows up with its index after the fault is remediated.